**A twelve-person project with forty users**

A department coordinator at a university adds up seven daily user counts for a Claude chat project and gets forty, though only twelve colleagues use it. Anyone active on several days was counted several times.

Rollup mode of the Claude API's Get Chat Project Usage endpoint (`GET /v1/organizations/analytics/apps/chat/projects`) avoids this. It is enabled by sending `starting_date` and aggregates over the whole date range. Addable counters are summed across days, but a distinct count is never summed where summing could double-count. Depending on the field, the range value is recomputed exactly over the window, is approximate with typical error under 2%, is null, or, for creation-event counts whose per-day values cannot overlap, is a per-day sum that is itself exact. Her field, `distinct_user_count`, is recomputed exactly. The endpoint requires a Claude Enterprise plan and an API key with the `read:analytics` scope.